# Code review: adding a building code tool to a Claude API agent

The pull request adds a tool to a TypeScript agent that runs its own tool-use loop against the Claude API. The submitted definition:

```json
{
  "name": "lookup_building_code",
  "description": "Gets code info.",
  "input_schema": {
    "type": "object",
    "properties": {
      "section": { "type": "string" }
    },
    "required": ["section"]
  }
}
```

**Structure: approved.** The three parts of a tool's JSON schema, `name`, `description` and `input_schema`, are all present.

**Description: change requested.** "Gets code info." gives Claude little to work with, and the description is what it reads to decide whether the tool fits the task. Vague descriptions are the top cause of agents misfiring or skipping tools they were given. Say what the tool looks up, by which key, and what it returns, and describe the `section` input too:

```json
{
  "name": "lookup_building_code",
  "description": "Look up a specific building code section by its identifier. Returns the full text of that code section.",
  "input_schema": {
    "type": "object",
    "properties": {
      "section": {
        "type": "string",
        "description": "The building code section to look up"
      }
    },
    "required": ["section"]
  }
}
```

**Wiring: change requested.** The diff adds an `if` branch for the new tool inside the loop, but the loop should stay as it is. Supporting another tool takes two changes. The definition joins the `tools` array sent in the request body, and the function that dispatches on the tool name gains one case:

```typescript
function runTool(name, input) {
  switch (name) {
    // existing cases stay here
    case "lookup_building_code":
      return lookup_building_code(input.section);
  }
}
```

Here `lookup_building_code` is the function that already exists in the codebase, and `input` is whatever Claude supplied for the call. Please remove the branch from the loop and move the call into this switch.